**Design note: moving our Claude ticket classifier into the support workflow**

**Context.** Our team has a script that calls the Claude API to label each support ticket with an intent. To use it in our support workflow, we must decide how it fits the architecture of our greater ticket routing system. Two options exist: push-based, where the ticketing system triggers our code by webhook, and pull-based, where our code requests tickets on a schedule.

**Constraint.** The APIs offered by the ticketing system determine which option we can take. We reviewed ours and found that it supports both outgoing webhook events and retrieval of recent tickets, so both options remain open to us. A team whose system offers different APIs could reach a different result.

**Comparison.** Push has the advantage in web scalability. Pull has the advantage in effort, being the easier of the two to implement.

**Decision.** We will start with pull. Two engineers are assigned to this project and ticket volume is modest, so ease of implementation outweighs scalability for now. Push stays on record as the option to revisit if web scalability becomes the priority.

**Work required regardless.** The script needs to be wrapped in a service under either approach, so that task was scheduled before the decision was final.

**Reference.** For evaluation, we will follow Anthropic's classification recipe at https://platform.claude.com/cookbook/capabilities-classification-guide, which offers detailed eval guidance along with more example code.